**Test plan: a client wrapper for Claude API message threads**

The wrapper under test builds requests for message threads (beta), in which a create request sends the full conversation and each continue request sends only new messages. The tests inspect the outgoing request bodies.

**Test 1: fixed fields are repeated.** Create a thread that sets `model`, `thinking` and `output_config`, then send three more turns. Assert that each continue request contains all three with the create request's values, and that it contains neither `system` nor `tools`, which the thread keeps. The SDK thread helper resends fixed fields on its own, and the wrapper has to match that behavior.

**Test 2: a paused turn resumes empty.** Simulate a response with `stop_reason: "pause_turn"` on a request that does not enable Resumable Messages. Assert that the next request continues from that response's `id` with `"messages": []`.

**Test 3: input waits during a pause.** Submit a user message while the turn is paused. Assert that the wrapper queues it, since the API rejects a new `user` message in that state.

**Test 4: a failed resume replays.** Answer the resume request with a 404 error. Assert that the wrapper sends a new create request with the full conversation and that the paused response is part of it. The helper does this when `send()` is called with no messages (`Send()` in Go and C#, `send_message()` in Ruby).

**Test 5: stale thinking is removed.** Configure a model with preserved thinking, then change `tools`. Assert that the new create request has none of the earlier `thinking` or `redacted_thinking` blocks. The change invalidates them, and sending them can return a "bound to a different conversation" 400 error. Force a later replay and assert that they are still absent. The accepted cost is that the model answers without that earlier reasoning.